**Q: If I add my projects from the old Claude Science desktop app to Claude, what actually comes along with them?**

Each project you choose brings its chats, its project instructions, its project memory, and its saved files. Saved files include figures and PDFs, and they keep a record of how each one was made wherever the standalone Claude Science app saved such a record.

Organizations with HIPAA compliance enabled get less. Their skills, Specialists and memories stay behind, project memory included. What their code printed also stays behind, unless something that does come over repeats that output. Members who still have access to the standalone app can download or copy their skills and Specialists to keep them.